Token usage, status events, and the inputs and results of tools count as detail when you follow a Claude Managed Agents session in a terminal. The transcript itself gives you messages and tool calls with how long each call ran and how it ended, and a status bar says running, idle, or waiting for approval. For the extra detail from the first screen, start `ant beta:sessions connect` (version 1.32.0 or later of the `ant` CLI) with `-v`, the short form of `--verbose`. Pressing Ctrl+O switches it on or off during the session.